**Terminated and excluded HTTPS tunnels in Anthropic Sandbox Runtime (srt), compared**

Setting the experimental `network.tlsTerminate` option, which requires Node or Bun 1.4 or later (`SandboxManager.initialize` throws on an older Bun), splits HTTPS CONNECT tunnels into two kinds. A terminated tunnel is decrypted in-process by srt. A tunnel to a host matching `network.tlsTerminate.excludeDomains`, whose patterns use the `allowedDomains` syntax, is passed through opaquely.

| | Terminated | Excluded |
|---|---|---|
| Requests visible to srt | Yes, decrypted | No |
| `network.filterRequest` | Can filter requests | Does not apply |
| TLS handshake | Terminated in srt | Client completes it with the real upstream |
| Counts toward `maxTunnels` | Yes | No |

Exclusion removes credential injection from the host's HTTPS traffic but not the domain allowlist. It exists for mTLS upstreams, where only the in-sandbox client has the client certificate, and for certificate-pinning clients that reject srt's MITM certificate.

Capacity matters on the terminated side. `network.tlsTerminate.maxTunnels` (integer, 1 to 65536, default 256) limits concurrent terminated tunnels, idle keep-alive ones included until they close. Beyond it, a CONNECT receives `503` with `X-Proxy-Error: too-many-tunnels`, and a violation is recorded once per command until half the slots are free. At the cap, even a non-TLS CONNECT like SSH is refused if its host would be terminated.

Trust needs attention on the excluded side. The client verifies those hosts itself, and srt's variables (`SSL_CERT_FILE`, `GIT_SSL_CAINFO`, ...) replace each tool's trust configuration, so a site-local root must be added with `network.tlsTerminate.extraCaCertPaths`. Those PEM files are appended after the MITM CA and host roots. Nothing but `CERTIFICATE` blocks is copied, which keeps private keys out, and missing, unreadable or certificate-less files are skipped.